If a Python `AnthropicAWS` client (beta, for Claude Platform on AWS) sends a bearer token when you expected SigV4 signing from the default AWS credential provider chain, check whether `ANTHROPIC_AWS_API_KEY` is set. That variable ranks fourth and the chain ranks fifth. Constructor arguments beat both. First comes `api_key`, which produces an `Authorization: Bearer` header. Second is the pair `aws_access_key` and `aws_secret_key`, and third is `aws_profile`; both of those sign with SigV4. This ranking is the client's credential precedence.